An administrator who wants a script to report which custom roles exist in a Claude Enterprise organization, and what each one grants, can read that information through the Admin API. Editing is a different matter: custom roles are managed in claude.ai organization settings, and some are provisioned by Anthropic, while the API only reads them. The read-only endpoints sit under `/v1/organizations/rbac_roles`, exist only for Claude Enterprise, and return the organization's own roles and their permissions.